Sites.Read.All, revoked alone, doesn't cut Claude's Microsoft 365 connector off from SharePoint files, because Files.Read.All also covers files stored in SharePoint. To block OneDrive and SharePoint files for work or school accounts, revoke Files.Read, Files.Read.All, Files.ReadWrite.All and Sites.Read.All in Microsoft Entra, plus any other Files or Sites permission in the grant. That blocks file search, folder search, file reads and file write tools. Email continues to work, and Mail.Read keeps email attachments readable.